# How to run your first plugin customize session in Claude

A customize session is a conversation in which Claude rewrites a plugin, the package of skills and connectors for one role, so that it fits your team.

1. **Set up first if you are new.** The `/setup-claude` command guides a newcomer through adding a first plugin and its connectors.
2. **Open the session.** Go to your plugins, select the one you want to change, and pick **Edit with Claude** from its menu. Claude may reply that customizing is only available in the desktop app. In that case, begin the session in Claude Desktop.
3. **Let Claude look around.** It checks your connected tools, such as Slack, email, and Drive, for evidence of which systems your team relies on.
4. **Answer its questions.** Claude asks you to confirm what it found and to supply what it could not work out. There is no fixed questionnaire, because the questions vary with the plugin and with what your workspace already holds. Volunteer anything else it should know about how your team operates.
5. **Wait for the rewrite.** With your answers in hand, Claude updates the skills to refer to your tools, adds the connectors that match, and packages the result.
6. **Review the output.** You get a summary of the changes and a file card for the plugin. Click through any file in the card to read its instructions.
7. **Click Save plugin.** This adds the plugin to your account.

A plugin added in Claude on the web or in Claude Desktop is stored with your account rather than on your computer.